**I assumed a copyright complaint about a Claude user had to go to Anthropic on paper. Is that right?**

Paper is only one of two routes. Anthropic accepts notices of copyright infringement by a Claude user either through a form or by mail. The form is linked from the Anthropic Privacy Center article titled "I think a user is infringing my copyright. How do I report it?" on privacy.claude.com. Mailed notices go to Anthropic PBC in San Francisco, marked "Attn: Legal / Copyright Agent." Written claims have required contents, including a signature, which may be electronic or physical, and a description of the copyrighted work.